An admin who can accept the terms is one of three requirements for offering zero data retention (ZDR) on Claude to end customers, the customers of your company. Find out who that admin is and how to open Anthropic's Verification Portal. The other two requirements are an organization for end-customer traffic and user profile IDs on requests, and you can get the terms while those are still being set up. Also check whether your company's own Claude usage needs a separate organization from the one carrying end-customer traffic.